**Where an accepted prompt is remembered**

A data engineer accepted his company's settings prompt in Claude Code last week, and his help desk asks where that decision is stored. He also notices that a colleague who authenticates differently is asked again at different times.

Claude Code records approval of server-managed settings (central configuration on Claude for Teams and Claude for Enterprise) in the user's configuration directory. That directory is `~/.claude` unless `CLAUDE_CONFIG_DIR` is set.

What gets recorded depends on the credential used to fetch the settings:

- A saved claude.ai login or the keyless Console sign-in: one approval per organization.
- A Claude apps gateway sign-in: one approval per gateway, except none for a loopback development gateway over plain HTTP.
- Any other credential, such as an API key: one approval kept with the cached settings.

This explains why the two colleagues see different behavior.